A support specialist filing a bug report in a hurry asks what the least is that has to be filled in. For Canopy, the project management app specified in the build plan of Anthropic's archived `riv2025-long-horizon-coding-agent-demo` repository, the Zod schema `CreateIssueSchema` requires three things: a UUID `projectId`, a `type` such as `'Bug'`, and a `summary` of 1 to 255 characters.

```typescript
projectId: z.string().uuid(),
type: IssueType,
summary: z.string().min(1).max(255),
priority: Priority.default('Medium'),
storyPoints: z.number().min(0.5).max(100).optional(),
labels: z.array(z.string()).default([]),
components: z.array(z.string()).default([]),
```

Left unset, `priority` becomes `'Medium'`, and `labels` and `components` become empty arrays. Optional fields include `storyPoints` (from 0.5 to 100), `assigneeId`, `epicId`, `parentId`, `sprintId`, `dueDate` and `timeEstimate`, which must be a non-negative integer. The four ID fields are UUIDs and `dueDate` is a datetime string.